A board-game rules assistant in Ruby must attach one additional header and one additional query-string value to its Claude calls. Finding no named argument for either, its developer considers patching the gem's internals.

No patch is needed. The Anthropic Ruby SDK sends extra or undocumented parameters to any endpoint through three keys under `request_options:`. `extra_query` adds to the query string, `extra_body` to the request body and `extra_headers` to the headers:

```ruby
anthropic = Anthropic::Client.new
value = "example"
message = anthropic.messages.create(
  max_tokens: 1024,
  messages: [{role: "user", content: "Who goes first?"}],
  model: :"claude-opus-5-6",
  request_options: {
    extra_query: {my_query_parameter: value},
    extra_body: {my_body_parameter: value},
    extra_headers: {"my-header": value}
  }
)
```

The names above are placeholders. An `extra_` parameter overrides a documented parameter that has the same name, so for security reasons these options should carry trusted input data only. Text typed by players does not belong there.